Whether a customer can pay for its own Claude usage inside another company's app depends on how that customer buys Claude. A Pro, Max, Ultra, Team, or Enterprise subscription doesn't qualify. Neither does access through a cloud provider like Bedrock, Vertex AI, or Foundry, nor a Claude Console organization whose payments run through the AWS, Google Cloud, or Azure marketplace. Only a Console organization billed directly by Anthropic is eligible for linked billing, the beta feature that provides this arrangement.